A video-transcoding assistant lets Claude drive command-line encoders. One day its Python handler crashes with a missing-key error: it read `command` from Claude's request, and the key was absent.

The Claude API's bash tool (`bash_20250124`) sends one of two shapes in `tool_use.input`: `{"command": "<string>"}` or `{"restart": true}`. A handler checks for `restart` first. When it is present, the handler resets the shell session and returns a confirmation string. Otherwise it runs `command` and returns stdout and stderr combined.

```python
def handle_bash(tool_input, shell):
    if tool_input.get("restart"):
        shell.reset()
        return "Shell session restarted."
    stdout, stderr = shell.run(tool_input["command"])
    return stdout + stderr
```

Here `shell` is the application's own session object, which runs commands in an isolated environment. The returned string becomes the content of the `tool_result`.